**`!` items in a Claude Approvals policy file**

A `!` item in `.claude/approvals.yml` always needs quotes, and the kind depends on where the item sits. Outside a condition, put double quotes around it, as in `"!"`. Inside a condition, use single quotes. Leaving the quotes off has a hard consequence: Claude Approvals refuses a policy file that has an unquoted `!` item. The rule applies in every part of the file.